**`anthropic` 1.x and the Python 3.10+ minimum**

`anthropic` 1.x, the Python SDK for the Claude API, requires Python 3.10 or later. Adopting it involves lifting a 3.9 floor wherever one is declared or tested:

- `requires-python = ">=3.9"`
- trove classifiers
- a `3.9` entry in the CI matrix
- tox or nox environments
- a `python:3.9` base image

Dropping 3.9 is a decision for the project's owners. Nothing breaks for those who stay on it, as `pip` goes on resolving the last 0.x release.